`CHARACTER_LIMIT` is the cap on MCP tool response size recommended by the mcp-builder skill's Node/TypeScript MCP Server Implementation Guide (SDK v2), which calls 25,000 characters a good default. The guide warns that the length to measure is that of the text the tool actually sends, not an intermediate value, because pretty-printing and the page fields also count. Its complete example defines the constant this way:

```typescript
const CHARACTER_LIMIT = 25_000;
```